A landscape architect archived a conversation about drainage options months ago and now needs its conclusions. She has been scrolling through old sessions by hand.

Claude Desktop on third-party (3P), version 19.56994.0 or later, gives Claude a search of the user's other sessions on the device. It works from a chat or a task, and it finds tasks, chats, and archived sessions, so she can ask Claude to locate the drainage discussion. With the search, Claude can also list recent chats and tasks and read one of them.

The search keeps projects apart, so she should ask from inside the project that holds the old conversation, or from outside any project if it belonged to none. It doesn't find runs of scheduled tasks, and it doesn't reach Code sessions.